**What was going wrong with incident detection on Anthropic's CI team before Claude was involved?**

Sachin Malhotra, an engineer on Anthropic's Continuous Integration (CI) team, named two major failure modes in his August 18, 2026 article on Claude Tag as on-call first responder. First, it is hard for humans to have the foresight to set perfect alert rules with perfect thresholds, especially without enough data to analyze traffic patterns. Second was alert fatigue, since checking and vetting every alert that fires is tedious.

To address the first problem, the team has Claude analyze the data and incoming alerts for the first few days of a new service. Claude suggests additional rules and fine-tunes any that are overly broad or narrow.